**As a developer, my habit is to skim a script before I run it. Can Claude at least grep the renderer in `k12-lesson-plan-creation` to see how it behaves?**

The skill rules that out. In anthropics/k12-teacher-skills, the `k12-lesson-plan-creation` skill tells Claude: "Do not open, cat, head, or grep the renderer scripts". The rule covers everything in the `scripts/` directory, including `render_all.sh`, the script that turns `lesson.json` into Word documents. The stated reason is that the scripts' behavior is fully specified in the skill's `rendering/docx.md`. Claude is expected to run the render command without reading its code.